To record a Zoom Video SDK session to the cloud from a Windows app, the code first asks whether recording is possible, then begins it, then responds to consent, and finally ends it. Those four stages map to `canStartRecording()`, `startCloudRecording()`, the `onCloudRecordingStatus()` callback and `stopCloudRecording()`, in that order. The partner-built Zoom plugin in Anthropic's `knowledge-work-plugins` repository calls this sequence the cloud recording flow.